# Decision Guide: Agent Field or Session Field in Claude Managed Agents (Go SDK)

Claude Managed Agents (beta) has two creation calls in the Go SDK. `client.Beta.Agents.New` takes `anthropic.BetaAgentNewParams` and builds the persistent agent. `client.Beta.Sessions.New` takes `anthropic.BetaSessionNewParams` and starts a session from an agent that already exists. Use the cases below to place a setting.

**You are choosing the model.** Set it on the agent as a config struct:

```go
Model: anthropic.BetaManagedAgentsModelConfigParams{ID: "claude-opus-5-6"},
```

**You want both built-in tools and tools from an MCP (Model Context Protocol) server.** Put them on the agent, together in one `Tools` list. One entry sets `OfAgentToolset20260401` to a `&anthropic.BetaManagedAgentsAgentToolset20260401Params{...}` value, and another entry sets `OfMCPToolset`.

**You need the session to run one exact agent version.** Decide this at session creation by choosing the typed variant of `Agent`:

```go
Agent: anthropic.BetaSessionNewParamsAgentUnion{
    OfBetaManagedAgentsAgent: &anthropic.BetaManagedAgentsAgentParams{
        ID:      agent.ID,
        Version: anthropic.Int(agent.Version),
    },
},
```

In Go SDK 2.16.0 and earlier the field name is `OfBetaManagedAgentsAgents`. When no specific version is needed, the `OfString` variant with `anthropic.String(agent.ID)` is enough.

**You want async tools.** Enable them in the session parameters:

```go
AsyncTools: anthropic.BetaManagedAgentsSessionAsyncToolsParamsUnion{
    OfEnabled: &anthropic.BetaManagedAgentsSessionAsyncToolsEnabledParams{},
},
```

Model and tools are defined on the agent object, although a session can override them for itself alone through the `agent_with_overrides` form of `agent`.